**SDK hooks, logging transports and proxies as capture points**

An SDK hook, a logging transport and a proxy are three ways to record Claude API requests at the HTTP layer, which is the preferred place to capture when diagnosing preserved thinking. That check, present on models such as Claude Fable 5.1 and Opus 5.5, compares a replayed `thinking` block's `signature` with the conversation as sent. Use one of these capture points where possible. Recording the application's own message objects instead conceals re-serialization, the very change that the check detects.